**Getting sums from Zoho Books without listing every document**

When only a sum is needed from Zoho Books, listing each document is the more expensive route. The connector can instead reply with just a count and totals. Anthropic's small-business plugin notes this in the Zoho Books reference for its month-end-prep skill, describing it as the cheaper way to obtain sums. The setting that produces this reduced reply is `response_option=3`.